**Following a Drive file's changes and reading its labels**

A publicly reachable webhook is the prerequisite for subscribing to one file's changes by push channel in the Google Drive API v3. With that in place, the subscription is made with this call:

```
POST /files/{fileId}/watch
```

Finding out which labels have been applied to a file is a separate request. According to the google-drive-api skill in the claude-tag-plugins repository, the endpoint for it is `GET /files/{fileId}/listLabels`.